At a company that makes a language-tutoring chatbot, a backend engineer has followed the usual step for finding key settings in the Claude Console. He opened the Data retention page and selected **Organization** from the dropdown menu at the top. The **Encryption keys** section still isn't there.

That section belongs to customer-managed encryption keys (CMEK), and at this point its absence has two possible causes. The first is personal: the engineer's role doesn't include the section. The second applies to the whole company: CMEK isn't turned on for the organization.

Each cause leads somewhere different. If the role is the obstacle, the work calls for a role that includes the section. If CMEK is off, the engineer contacts the company's Anthropic account team, which turns it on.